**Q: Claude says it spawned teammates, but no new terminal panes opened. Where do I see them?**

If your Claude Code agent team is running in in-process mode, look below the prompt input. In that mode teammates are listed in the agent panel there, and separate panes belong to split-pane mode. Press the up and down arrow keys to select a teammate, then press Enter to view it.

Teammates are the Claude Code instances that the lead session coordinates in an agent team. The feature is experimental and disabled by default, so confirm as well that `CLAUDE_CODE_EXPERIMENTAL_AGENT_TEAMS=1` is set in your `settings.json` or environment.